**MCP Apps in the Connectors Directory**

MCP Apps are remote MCP servers that surface interactive UI. Because they are remote servers, their authors submit them to Claude's Connectors Directory the way other remote servers are submitted, through the developer portal at claude.ai/directory/manage. An MCP App submission carries one addition: carousel screenshots for the directory listing. These are 3–5 images in PNG format, at least 1000px wide.